The **OAuth consent screen**, found in the Google Cloud Console under **APIs & Services → OAuth consent screen**, must be configured before an admin creates the OAuth client that Claude Desktop on third-party inference uses for Google's remote MCP servers, if the project doesn't have one yet. The **Internal** user type fits when all users belong to the organization's Google Workspace. Choosing **External** requires adding every user as a test user while the app is in testing; anyone left off has their sign-in blocked by Google.